**Q: What's the raw HTTP call for attaching a Bedrock project to a customer's user profile under Enterprise Frontier Safeguards (EFS)? Endpoint, headers, body, permissions, please.**

Send this beta request, with the profile's `uprof_` ID in the path:

```text
POST /v1/user_profiles/{profile_id}/providers/aws/bedrock_workspaces
anthropic-beta: user-profiles-bedrock-workspaces-2026-10-21
```

The body has two fields:

- `workspace_arn`: the Amazon Bedrock project's ARN, exactly as AWS returned it. Despite the field's name, the value is the project ARN.
- `application_token`: the token obtained for that project from `aws bedrock start-trusted-access-program-project-application`.

Authenticate with a credential that belongs to an Organization Admin of your Anthropic organization. You can tell that the link succeeded when the response contains an ID starting with `bewo_`.